`0.0.0.0/0` as an entry in `upstream.allowed_ips` removes the protection against server-side request forgery in `mcp-proxy`, the proxy of the Claude Enterprise MCP tunnel stack. That protection is IP validation, and `disable_ip_validation` removes it as well. Neither one is the answer to an `IP validation failed` message in the proxy's log. Keep validation on, and if the MCP server's address is legitimate, allow the narrowest range that covers it.